ticket-triage, a skill in Anthropic's customer-support plugin, states in its own description when it should be used: at the moment a new ticket comes in. It lists four needs that call for it. The ticket may need categorization, it may need a priority on the P1–P4 scale, someone may need to decide which team should handle it, or it may need checking as a duplicate or known issue before it is routed.